**A reply displayed above the prompt it answers**

A viewer that re-sorts Claude Enterprise local session messages by time may place an assistant reply before its prompt. The Compliance API rebuilds several messages from one inference call and stamps them all with that call's time, leaving a sort nothing to separate them. Keeping the order of the response avoids the problem. For recognizing a message across fetches, `id` is stable while the turn is retained. The shared timestamp field to avoid sorting on is `created_at`.